**Look up, then replace: changing a repository credential in Python**

Putting a new GitHub token on a repository that a Claude Managed Agents (beta) session has mounted takes a lookup followed by a write. The lookup lists the session's resources and reads an ID shaped like `sesrsc_01ABC...` from the first one. The write sends that ID, the session ID and the new token:

```python
listed = client.beta.sessions.resources.list(session.id)
repo_resource_id = listed.data[0].id

client.beta.sessions.resources.update(
    repo_resource_id,
    session_id=session.id,
    authorization_token="ghp_your_new_github_token",
)
```

The method that performs the rotation is `client.beta.sessions.resources.update`.